The founder of a small furniture workshop has stared at a blank page for an hour, unsure what a hiring ad should say and in what order. The job-post-builder skill in Anthropic's Small Business plugin has a worked example whose job post follows the reference file `job-post-structure.md` and has seven sections:

1. Opening hook: why the role exists now.
2. About the company: 3–4 sentences, which Claude asks for or infers from context.
3. About the role: what success looks like 12 months in.
4. What you'll do: 5–6 bullets, each led by an action verb.
5. What we're looking for: required versus preferred qualifications.
6. Compensation.
7. How to apply: one sentence.

The length target is 500–650 words. In the made-up Senior Product Manager sample, one bullet begins "Own the checkout roadmap from discovery through launch…".